`SetAudioFile()` gives the Zoom plugin's `VirtualMic` example (Windows Video SDK) a PCM file to play as microphone audio. The send loop reads from that file, and when a read returns no data it loops back by calling `clear()` and `seekg(0)`. If no file stream is open and good, the class produces a 440 Hz sine wave, the note A4.

```cpp
if (!hasData) {
    m_fileStream.clear();
    m_fileStream.seekg(0);
    m_fileStream.read(buffer, BYTES_PER_CHUNK);
    hasData = m_fileStream.gcount() > 0;
}
```